**Marking which tools only look and which ones delete**

Oleg builds a photo archive assistant with two custom tools: one searches albums and the other removes duplicates. His workaround has been to type "READ ONLY" or "DELETES FILES" in capitals inside each tool's description text.

The Python Agent SDK has a dedicated place for this information. `SdkMcpTool`, the dataclass that defines an SDK MCP tool created with the `@tool` decorator, has an `annotations` field that takes a `ToolAnnotations` value. Its hints include `readOnlyHint`, `destructiveHint`, `openWorldHint` and `maxResultSizeChars`. The search tool is a candidate for `readOnlyHint` and the duplicate remover for `destructiveHint`. The field is optional and defaults to `None`, so it is the only one of the five `SdkMcpTool` fields that a tool can go without.

```python
# Last field of the SdkMcpTool dataclass
annotations: ToolAnnotations | None = None
```